To save disk space, Amara makes quick copies of a large repository with `cp -al`, which links files instead of duplicating them. When she asked Claude Code to set up a separate working copy for a feature branch, it refused.

Worktree creation changed in Claude Code 2.1.323. A worktree is an additional checkout attached to the same git repository. Claude Code now refuses to create one from a checkout whose `.git` folders are links or hold hard links. The changelog names two examples: git-new-workdir layouts and `cp -al` copies like Amara's.

The recommended remedy is a plain clone. Once Amara works from an ordinary clone of the repository instead of her hard-linked copy, that refusal no longer applies.